# Deepgram and AssemblyAI Compared in the Zoom Plugin's RTMS Examples

The Zoom plugin in anthropics/knowledge-work-plugins includes two examples that pass audio from an `@zoom/rtms` client to an external real-time transcription service, one for Deepgram and one for AssemblyAI. Both forward every buffer from `client.onAudioData` and shut the service down in `client.onLeave`. The calls on the service side differ at each stage.

| Stage | Deepgram | AssemblyAI |
|---|---|---|
| Package | `@deepgram/sdk` | `assemblyai` |
| Client | `createClient(process.env.DEEPGRAM_API_KEY)` | `new AssemblyAI({ apiKey: process.env.ASSEMBLYAI_API_KEY })` |
| Live object | `deepgram.listen.live({ ... })` | `aai.realtime.createService({ sampleRate: 16000 })` |
| Sending audio | `connection.send(buffer)` | `transcriber.sendAudio(buffer)` |
| Result handler | `connection.on("Results", ...)` | `transcriber.on("transcript", ...)` |
| Text field | `data.channel.alternatives[0].transcript` | `transcript.text` |
| On leave | `connection.finish()` | `transcriber.close()` |

Setup is where the two examples diverge most. The Deepgram example names a model and formatting options when it opens the live connection:

```javascript
const connection = deepgram.listen.live({
  model: "nova-2",
  language: "en",
  smart_format: true,
  punctuate: true,
});
```

The AssemblyAI example passes only a sample rate, written as 16000, and then connects in a separate call:

```javascript
const transcriber = aai.realtime.createService({
  sampleRate: 16000,
});

transcriber.connect();
```

Reading results also differs in depth. Deepgram's text sits inside the first entry of `data.channel.alternatives`, while AssemblyAI's text is the `text` property of the object passed to the `"transcript"` handler. In both examples the text is logged only when it is present.